Streaming tool runners in the Claude SDKs (beta) are read through an outer and an inner iteration. The outer one advances turn by turn, where a turn is one API call, and supplies a single stream each time. The inner one walks through that stream's events. Python, TypeScript, C#, Go, Java and Ruby all share this shape. In Python, with `runner` created using `stream=True`, it looks like this:

```python
for message_stream in runner:
    for event in message_stream:
        print("event:", event)
```